**We've set permissions for our Claude Code agents, so an agent doing something off-purpose should already be covered, right?**

Permission checks alone can miss drift and misuse, and Reva.ai is built to catch those cases. Reva is one of the vendors with a Claude Compliance API integration, and it brings runtime authorization to Claude Code and Claude Enterprise agents. Runtime authorization here means that policy is evaluated at the moment of action, which Reva does through pre-tool hooks and Inference Hooks. Each request is checked against the agent's purpose and its normal patterns. The Compliance API itself is available to Claude Enterprise plans and Claude Platform customers.